The tool search tool on the Claude API can find and call deferred tools, meaning those marked `defer_loading: true`. When it is in the request, deferring a tool does not put it out of reach, so a tool that is not yet available should be kept out of `tools` entirely. On the turn it becomes available, append it with `defer_loading: true` and a `tool_addition` block (beta `mid-conversation-tool-changes-2026-07-01`). That form keeps preserved thinking valid on models such as Claude Fable 5.2.